**Filtering keys by workspace still works, but the result looks different**

An audit tool might ask the Claude Admin API for the keys of one workspace and then print each key's workspace. After a switch to API version `2026-10-21`, the request half needs no edit, since the `workspace_id` filter on the list endpoint is unchanged. The printing half breaks: keys that are listed, retrieved or updated no longer include a top-level `workspace_id`. The replacement is `scope`, and its values are not the ones the removed field had, so any logic built on them needs review.